An office manager at a dental lab is blocking out her fall calendar and needs the dates for the free online sessions about the software her team uses. Anthropic announced this schedule for the Claude for Small Business partner webinar series, in which each partner hosts a live webinar on its connector. September has Notion (Sept. 25). October has RingCentral (Oct. 1), Zoom (Oct. 8), monday.com (Oct. 12), Expensify (Oct. 13), Apollo (Oct. 15), HubSpot (Oct. 20), Gusto (Oct. 21), Zapier (Oct. 22), Xero (Oct. 27), Clay (Oct. 28), and TikTok (Oct. 29). November has Alignable (Nov. 5) and Atlassian (Nov. 17). If her lab runs on Gusto and Xero, she would register for Oct. 21 and Oct. 27. Anthropic said it would add more webinars in the coming weeks.